To see how a widget behaves inside Claude's real iframe sandbox, with the real `hostContext`, the MCP server has to be connected to Claude itself. Registering it as a custom connector in claude.ai does this, and during local development the server is added via a Cloudflare tunnel. This testing approach for MCP apps, which are MCP servers with in-chat widgets, is the one recommended by the `build-mcp-app` skill in Anthropic's `mcp-server-dev` plugin.